Because SDL handles the color conversion itself, the Zoom plugin's GTK example for the Zoom Video SDK on Linux can send YUV frames to a texture as they are. The update goes through `SDL_UpdateYUVTexture`, followed in order by `SDL_RenderClear`, `SDL_RenderCopy` and `SDL_RenderPresent`. The class that holds the SDL objects for this is declared as follows, and the method doing the work is `VideoRenderer::renderFrame`.

```cpp
class VideoRenderer {
public:
    VideoRenderer(Gtk::Widget* container);
    ~VideoRenderer();
    void renderFrame(const unsigned char* yuvData, int width, int height);
private:
    SDL_Window* m_window;
    SDL_Renderer* m_renderer;
    SDL_Texture* m_texture;
};
```